One or two retries are the recommended handling for an empty file list at the end of a Claude Managed Agents (beta) turn. An agent may have saved its report to `/mnt/session/outputs/` successfully while the Files API has not yet indexed it, so the first `files.list` call comes back with nothing. The delay is short, roughly 1-3 seconds counted from `session.status_idle`, and it is known as indexing lag.